# Runbook: Recovering a Lost Bundle Target ID in Claude Tag

**Situation.** A job attached a Claude Tag Bundle (a named set of access for Claude) to a Slack channel, then crashed before saving the response. You are about to rerun it and want to know what the rerun will do. This runbook uses the Python SDK and the beta Claude Tag API, available to Claude Enterprise organizations.

**Why the response matters.** Taking back access that you gave a channel or workspace is one of the jobs Bundles are meant for, alongside sharing the same access across channels, granting tools from a pipeline, and updating instructions for a set of tools. Taking access back means detaching, and detaching needs two IDs: the Bundle's and the Bundle target's. A Bundle target is a single attachment, and its ID arrives in the attach response.

**Rerun the attach call.** Attaching the same Bundle to the same place returns the Bundle target that already exists.

```python
import anthropic

client = anthropic.Anthropic()

target = client.beta.organization.claude_tag.bundles.targets.create(
    "capp_011CZkZjLP1cWxj5EtMmdgbq",
    target={
        "type": "slack_channel",
        "slack_channel_id": "slch_011CZkZmRt4vNq8sHbYw2KdX",
    },
)
print(target.id)
```

**Check the result.** For a channel, the target looks like this:

```json
{
  "type": "slack_channel",
  "id": "btgt_011CZkZpBv9yQd6wKhAr8MnU1CZkZwPd5fSj8tMxUr3ZcH",
  "slack_channel_id": "slch_011CZkZmRt4vNq8sHbYw2KdX",
  "created_at": "2026-10-19T16:21:44Z"
}
```

Store the `btgt_` ID next to the `capp_` ID.

**What the channel experienced.** After a Bundle is attached, Claude Tag notifies running sessions in that channel or workspace that their access changed. Your job sends no such notice itself.